Soft freeze is the milestone 2.5 months before a Model Context Protocol (MCP) specification release by which included proposals (SEPs) must be Final and merged. The release date does not move for unfinished proposals, so a SEP that misses soft freeze is considered for later releases. If it was already accepted, it keeps that status unless a substantial redesign requires another review. If it was awaiting a decision, it keeps its status and returns to the SEP review queue. Inclusion in a later release depends on the proposal's readiness and that cycle's scope.